AI notes, transcript excerpts and whether a recording was made are the three things a RingEX Phone user can get when looking back at one particular recent call through Claude. The call is located in that authenticated user's own call history. In the RingCentral plugin, which is listed in the Claude marketplace on claude.com, the skill that finds the call and produces this summary is `call-recap`.